**A 400 error from `thinking-display-titles-2026-12-01`**

A HIPAA-enabled organization gets a 400 error from the Claude Messages API for a request carrying the beta header `thinking-display-titles-2026-12-01`. Ordinary `thinking` and adaptive thinking are not the cause, since both qualify for HIPAA readiness as well as zero data retention (ZDR, Legacy or the beta Enterprise Frontier Safeguards). The header belongs to thinking titles (`display: "titles"`), which qualify for ZDR only.